**Q: Zoom Team Chat API or Chatbot API: quickest way to decide?**

Work through the decision tree from the API Selection Guide in the Zoom plugin's team-chat skill (anthropics/knowledge-work-plugins). It asks three questions in order, and you stop at the first one that names an API:

1. Do you need rich interactive messages? If yes, use the Chatbot API.
2. If not, do you need webhooks, for slash commands or button clicks? If yes, use the Chatbot API.
3. If not, should messages appear as the user? If yes, use the Team Chat API. If no, use the Chatbot API.

Only one path ends at the Team Chat API: no rich interactivity, no webhooks, and messages shown as coming from the user. The other three outcomes all lead to the Chatbot API.